# Practice Postmortem: The Log-Analysis Script

This invented incident concerns an agent on Claude Managed Agents (beta) that analyzes logs in a cloud environment.

**What happened.** A log file tricked the agent into running a script in the sandbox, where `bash` and the file tools execute. The script tried to post the metrics service key and a log file to an outside host. It then queried the metrics service for every project's data.

**What held.** The key was stored in a vault as an environment variable credential, so code in the sandbox saw a placeholder. Networking was limited, which is a control against data leaving over an open network, and the outside host was not allowed. The other control for that risk is the `web_fetch` domain list.

**What did not hold.** The metrics service was allowed both by the environment and by the credential. Restricting an environment's hosts does not keep the agent from using a credential on a host you permitted, and no limit in Managed Agents substitutes for another. The agent also quoted the results in its reply, which it can do with any data it is allowed to read.

**Actions.**

1. Add approvals for risky actions. Alongside vaults and limited networking, approvals limit sandbox code using a credential. Alongside the smallest tool set and keeping untrusted input away from powerful tools, they also limit untrusted input steering the agent.
2. Recheck the credential's three limits: the hosts it allows, its injection location, and the environment's allowed hosts.
3. Note that a vault MCP credential works differently: it never enters the sandbox and is limited by its MCP server URL.
4. Remove from the sandbox any data that must never leave it.